**Q: Our site is `app.example.com` and OAuth callbacks go to `auth.example.com`. Same company domain, so a Claude Linked billing app should publish fine?**

Not by default. When you publish a Linked billing app (Claude Platform OAuth, in beta), each redirect URI must be on the homepage's hostname, with any leading `www.` dropped, or on a subdomain of it. `auth.example.com` is a sibling of `app.example.com`, so it isn't covered. Putting the homepage on `example.com` covers both. Two exceptions exist. Local redirect URIs on `localhost`, `127.0.0.1`, or `[::1]` don't have to match. And if domains that your organization already proved cover the homepage and every non-local redirect URI, the redirect URIs don't have to be on the homepage's domain.